A new engineering manager is asked by his team what people will still decide once Claude works across the whole lifecycle. A diagram in Anthropic's "The path to an AI-native SDLC" (December 17, 2026) divides the work between Claude and a person. Claude drafts the intent, which states what to build, and a person accepts it. Claude writes the spec, and a person signs it off. Claude plans and then writes code, with a person approving the plan. Claude runs tests and fixes failures, and a person checks the results. Claude reviews every pull request (PR), while a person approves the PR and the release. Claude diagnoses incidents, and a person decides what to fix. Production issues then feed back into planning.